# Design note: AWS KMS key policies that name workspaces

An AWS KMS key used as a customer-managed encryption key (CMEK) for Claude can have a policy that lists workspaces. Those lists need upkeep, and a missing entry shows up differently depending on when it's hit.

**At verification.** A `compartment_uuid` condition must contain the compartment ID, which identifies a workspace in the policy, of each workspace the key is attached to. The separate `org_uuid` condition takes your Anthropic organization ID as a UUID with no `org_` prefix. A mistake in either fails verification.

**At request time.** A policy that lists workspaces but omits the current one is one cause of `cmek_key_disabled`, the 400 error raised when the key management service refuses Anthropic's call. It is third in the checking order: after a disabled key and removed access, and before an IP condition that blocks Anthropic's outbound IP addresses.

**When replacing a policy.** A key that already protects data needs the statement `AllowAnthropicCMEKDecryptExistingData`. It allows `kms:Decrypt` on resource `*` for the principal `arn:aws:iam::915198916910:role/anthropic-cmek-client-us`, under a `StringEquals` condition on `kms:EncryptionContext:anthropic:compartment_uuid`. List every workspace the key is or was attached to.

**On Claude Platform on AWS.** A workspace that doesn't exist yet can't appear in a list, so choosing the key during workspace creation fails with such a policy. Create the workspace without the key first, then add it to each list in the policy. Where the policy has no lists, `aws:SourceArn` must match the workspace's ARN and must stay in place. Take any `aws:SourceAccount` condition out of both service principal statements, because the source ARN is all that Anthropic's calls to the key send.